**Reply mode won't go back to inherited**

*Q: What's "reply mode" in Claude Tag, and why does my attempt to null it on a Slack channel fail?*

Reply mode is the setting that determines how Claude takes part in a channel. It is one of two exceptions to the usual clearing rule in the Claude Tag API, the beta API available to Claude Enterprise organizations. Normally, sending a setting as `null` makes a channel or workspace inherit it again, but a request that clears a stored reply mode returns `400`. (The other exception is an environment that's a restricted runner pool.) A rejected setting also means none of the request's other settings are stored, so leave reply mode out of the request, and it keeps its value.